Creating External Storage, editing it and then activating it each change where a Claude Console organization's data lives, so the Admin API expects an `org:admin` access token for them by default. Under `/v1/organizations`, they are `POST /external_storage`, `POST /external_storage/{external_storage_id}` and `POST /external_storage/{external_storage_id}/activate`. The same rule covers external keys (`POST /external_keys`, `POST /external_keys/{external_key_id}`) and the keys or buckets for Claude Models on Google Cloud (Google managed), set by `POST /providers/google/projects/{project_number}/data_controls`, which a Console Admin API key can never send. These are storage and encryption sensitive actions.